**Submit first or reply first when launching a background tool?**

*Python, Claude async tools. Claude asks for a test run. In what order do I kick off the job and answer, and what does that answer look like?*

Anthropic's Python async tool loop example submits the work to its thread pool executor and then returns a running result, a `tool_result` saying that the call isn't finished. This is the end of its `start_tests` function:

```python
packages[tool_use_id] = package
running[tool_use_id] = executor.submit(run_tests, package)
return {
    "type": "tool_result",
    "tool_use_id": tool_use_id,
    "content": f"Started the tests of {package}. They are still running.",
    "status": "running",
}
```

Four keys make up the block. The `tool_use_id` ties it to Claude's call, `content` names the package in plain words, and `"status": "running"` marks the call as still in progress.